Your company tracks its service applications in Okta, and one of those applications now has to send requests to Claude. Its Okta identity can do the authenticating: Claude Platform federates Okta service application identities to the Claude API. The token involved is short-lived and comes from your own identity provider, which in this case is Okta. The feature that makes this possible is called Workload Identity Federation, abbreviated WIF.